Connector sign-ins made outside **Code** in Claude Desktop on third-party (3P) survive a change of mode. On a device configured by MDM, a local file, or a bootstrap server, and without the migration to Claude Enterprise turned on, switching to standard Claude Desktop (where users sign in to claude.ai) leaves them in place and doesn't revoke them. The standard mode makes no use of these sign-ins. Claude Desktop on 3P starts using them again when the user switches back.